At least 3 days of waiting follow each manual delete when an organization on Claude Platform prepares a customer-owned Amazon S3 bucket for storage destination deletion under the Enterprise Frontier Safeguards (EFS) beta. Old object versions and delete markers count as contents, and the bucket's lifecycle rules need that time to remove them. The deletes themselves are sent with no version ID. They target only what still sits under `slab/` and `media/` a few days after the last data's retention period has ended.